**Briefing: what stays fixed when invoice-chase gains more invoice sources**

*Subject.* The invoice-chase skill in Anthropic's Small Business plugin has Claude draft reminders for unpaid invoices. Its reference file `v2_sources.md` brings more accounts-receivable (AR) systems into scope, including MYOB, NetSuite, QuickBooks, Xero, Zoho Books, PayPal, Stripe and Airwallex. AR refers to the money that customers owe the business. The file opens with the summary "More invoices in scope. Same tone-matching, same approval gates," and it closes with four rules under the heading "What doesn't change."

*Approval.* Claude is told to send nothing without the owner's explicit approval. Approval is given one batch at a time.

*Recipients.* A reminder may be drafted only for someone who appears in an AR report. The rule is worded "No reminder to anyone not in an AR report. Never from memory," so Claude is not to choose recipients by recollection.

*Tone.* Customers who pay reliably receive gentle reminders, and customers who are repeatedly late receive firm ones. The scoring of payment behavior is the same however many invoice systems have been added.

*Connectors.* A connector links Claude to an outside tool such as a ledger or a mailbox. The skill does not depend on having one. With no connector at all, the owner supplies an AR report as a CSV file, and drafted reminders come back.

The four rules cover, in turn, whether a message leaves, who can receive one, how firm it is, and the minimum input needed to run the skill.